**Are Claude's structured outputs only useful for text extraction, or do they fit other jobs?**

Extraction is one of several fits. On Claude Platform, structured outputs make responses follow a schema you supply, and the typical uses are:

- Extracting data from text or from images
- Sorting content into categories
- Generating structured reports
- Formatting API responses

In each case your code parses what comes back, so a predictable shape matters. For a weekly report with fixed sections, for example, you would describe those sections as fields in a JSON schema and send it in `output_config.format`. A supported model such as `claude-opus-5-6` then returns JSON with those fields in the response's text content block.